**JSON schemas in tool use with Claude**

JSON schemas are what a developer writes to describe each external tool or function for tool use, the Claude API feature that brings such tools into the model's responses. The model consults the schemas to work out when a tool is appropriate and how to use it. Where one is appropriate, the response can hold instructions for calling the tool, parameters included, in place of plain text. Tool use also has a "strict" mode, under which the JSON that the model outputs follows the schema you supplied in the input parameters.